**Does Anthropic have a worked example of a design brief that overrides the default style of Claude Opus 4.8? I'd like to model mine on it.**

Yes: a desktop landing page for a supplement brand called AEFRM. It describes the mood in detail as a cold monochrome atmosphere, with pale silver-gray tones deepening into blue-gray and near-black. That tonal system runs across the full page instead of bright accent colors.

The brief also asks for clear horizontal sections in a centered max-width container, generous margins, and a square, angular sans-serif with wider letter spacing than usual. It closes by limiting the colors to five hex values:

```text
Color palette should stay within this range:
#E9ECEC, #C9D2D4, #8C9A9E, #44545B, #11171B.
```

Claude Opus 4.8 follows explicit specs like this one precisely, which makes them a reliable way past its cream-and-serif default.